Tired of repeating "use metric units and our part-number format," a developer at a telescope maker saves those lines once so that every desktop work session with Claude follows them. Later she sees the same text while signed in to a second organization, an astronomy club.

She saved them in Cowork **Global instructions**, which are set at the account level and shared across all of a user's organizations. The **Instructions for Claude** section of Personal preferences works the same way.

That scope matters on Claude Enterprise with customer-managed encryption keys (CMEK). Cowork in Claude Desktop is encrypted with the telescope maker's key, but these two instruction fields are encrypted with Anthropic's key instead. They remain available in a CMEK organization, so her formatting rules stay in place, outside the company's key.